`agent_toolset_20260401` is the key of a `tools` entry in an `anthropic_beta_agent` resource of the Anthropic Terraform provider (beta). Its value holds a `default_config` and a `configs` list, and each item in `configs` is keyed by the name of a tool. The agent's `model` is an object with an `id`.

```hcl
model = { id = "claude-opus-5-6" }
tools = [{
  agent_toolset_20260401 = {
    default_config = { permission_policy = { auto = {} } }
    configs        = [{ web_search = { enabled = false } }]
  }
}]
```

Here the single `configs` item disables `web_search`.